**My Python port breaks out of the loop on any `session.status_idle`. The agent has a custom tool. Is that exit condition enough?**

Add a check on the stop reason, and leave only when it is `end_turn`. In Claude Managed Agents (beta), the Claude Agent SDK's `agent.query(...)` and `agent.receive_response()` give way to one pattern: open the event stream first, send the `user.message` inside that context, and branch on `event.type`. Below, `send_tool_result` stands for your own helper that runs the tool and sends a `user.custom_tool_result` event.

```python
with client.beta.sessions.events.stream(session.id) as stream:
    client.beta.sessions.events.send(
        session.id,
        events=[{
            "type": "user.message",
            "content": [{"type": "text", "text": "What's the weather in Tokyo?"}],
        }],
    )
    for event in stream:
        match event.type:
            case "agent.message":
                print("".join(b.text for b in event.content if b.type == "text"))
            case "agent.custom_tool_use":
                send_tool_result(event)
            case "session.status_idle":
                if event.stop_reason and event.stop_reason.type == "end_turn":
                    break
```